**Why does a PR-making Claude Managed Agents setup involve both a GitHub token and a vault? Looks redundant.**

They authenticate different steps of the pull request workflow. First, the agent edits files in the repo mounted by the `github_repository` resource. Second, it pushes the branch with `git` through `bash`; Anthropic's git proxy authenticates that push using the resource's `authorization_token`. Third, it creates the PR by calling the GitHub MCP server's `create_pull_request` tool, and that call is authenticated via the vault.

So the repo clone token and the MCP credential are separate. `authorization_token` is a GitHub Personal Access Token set on the resource, while the vault, attached to the session through `vault_ids`, holds the GitHub MCP OAuth credential.